The `context-1m-2025-08-07` beta header was given an end date for two models in an announcement of March 30, 2026. After April 30, 2026, it would have no effect on Claude Sonnet 4.5 and Claude Sonnet 4, and requests to those models exceeding the standard 200k-token context window would return an error. Anthropic named Claude Sonnet 4.6 and Claude Opus 4.6 as migration targets because they supported the full 1M token context window at standard pricing with no beta header.